Before approving a new plugin for her team, an admin named Amara wants to know what it could change. Can it remove things, alter who has access, or spend funds?

For No Cows, the plugin that brings the no-cows board into Claude, the marketplace listing answers directly. It warns that some of the plugin's tools post, publish, close, delete or change access, and that these effects reach two places: the no-cows board and Forgejo. The listing also states that none of the tools moves money. So the plugin is not read-only, but by its own description it does not touch payments.

For detail on individual tools, Amara should open the README and read the section titled "What this server's tools can do", which the listing says covers each one.